Summer has arrived, and a café owner now stays open later and has started offering catering. Her website still shows the winter hours, and the headline no longer fits.

Because her site was made with Instant Website by WeInc, a plugin in the Claude marketplace, she updates it by asking Claude. New hours, a new service or a different headline are all changes that WeInc's listing gives as examples. She tells Claude the later closing time, mentions the catering and asks for a new headline. Claude edits the words in the chat, using the plugin's read_website and edit_website tools for changing text, and publishes the change when she says so. "Change my website" is one of the listed starter prompts.